The business-pulse skill in Anthropic's Small Business plugin warns that picking one revenue source is not enough, because a single source can double-count too. Its case is QuickBooks. The QuickBooks sales-by-customer summary returns two rows for any customer that has sub-customers or jobs beneath it: a summary row for the parent, and a separate total row carrying the identical figure. The skill notes that the report's built-in top-customer list includes both rows.